PowerPoint icon search, in which Claude searches Microsoft's icon library, is not available in third-party platform deployments of Claude for M365. Those are the deployments whose model endpoint is the organization's own Vertex AI, Bedrock, Azure, or gateway endpoint. Earlier versions of the add-in offered icon search there too. The feature works with a Claude account sign-in.